**How should I lay out the top of my own hillclimb results page?**

*I'm running an eval hillclimb on my Claude API app (rounds of changes, each scored as a "variant") and want a page besides the generated `report.html`. What goes first?*

Variants go first and cases follow. Give each variant its own row containing a one-line description of the change, the held-out score with its interval, the train score, and the same guardrail and cost columns that the hillclimb status table carries. Mark which variant is best. The per-case breakdown comes below that block, so a reader meets the summary of each attempt before the detail of individual eval cases.